**How long `removeTools()` lasts (Anthropic TypeScript SDK)**

`BetaToolRunner.removeTools()` takes a tool out of the beta tool runner, the helper that executes tools during a conversation with Claude, and the removal persists. Whatever happens to the message history later, the tool stays removed. Restoring it means passing it to `addTools()` again. Both methods belong to the `inline-tools-2026-09-15` beta, which you list in `betas` when creating the runner.

```ts
runner.removeTools(queryDatabaseTool);
// later
runner.addTools(queryDatabaseTool);
```